# When a compaction request succeeds but returns no summary

In on-demand compaction, a beta feature of the Claude API enabled with the `compact-2026-09-04` header, an application sends its conversation with the `compaction` parameter and expects one `compaction` block holding a summary. The block appears only under a specific condition: the summarization call must end normally, with text, and without calling a tool. Any other ending still produces a 200 response, but its `content` is empty. For this reason, code should inspect `stop_reason` before searching for the block. A successful compaction reports `"compaction"`; otherwise the field holds the reason the summarization call ended.

Three of those reasons point to a change that can be made before resending. With `"max_tokens"`, the summary was cut off, and a larger `max_tokens` is needed. With `"model_context_window_exceeded"`, there was no space for the summarization prompt, so the retry should use shorter `instructions` or fewer messages. With `"tool_use"`, the model called a tool in place of writing, and the retry should carry `instructions` telling it not to call tools.

Two other reasons call for carrying on without a summary. `"end_turn"` means the call returned no text. `"refusal"` means the request was declined, and `stop_details` names the policy category responsible. A refusal is possible because summarization runs under the same safeguards as any other request. The summarizer's input is the whole conversation, earlier thinking included, regardless of whether custom `instructions` were given.

An empty result is not free. The call is billed and reported in `usage.iterations`, where usage is zero only when no call could be made. In all five cases the application may keep its existing history, continue the conversation, and compact at a later point.